**Timeline of an investigation that ends in a supplier flag**

This illustrative sequence follows the instructions of the `root-cause-capa` skill in Anthropic's Claude for Manufacturing plugin. A machined dimension has drifted, and `ncr-writeup` has already written the nonconformance record (NCR) and its Quality Register row.

**First run: a tie.** One candidate chain reads material lot variation → hardness above nominal → tool wear accelerated → dimension drift. A second candidate, unrelated to purchased material, is supported equally well. Claude is to report the tie, name the cheapest test that would tell the two apart, and hold back the supplier-caused flag, since a supplier claim is commercially serious and a tied candidate is not a lead.

**The test runs.** The result leaves the material chain alone in first place.

**Second run: the flag.** Now the leading candidate points at purchased material, so Claude emits the flag under `shared/contracts/supplier-caused-flag.md`, which triggers the plugin's Chain 5. At that moment it stamps `determination_made_at` and states that this is the middle timestamp of Chain 5's escape-to-RFQ metric and cannot be reconstructed later. The stamp keeps the time spent investigating apart from the time spent handing over to sourcing; lacking it, both would collapse into one figure.

**The register row.** Claude reads the row keyed `<site>_<ncr_ref>` and adds the 8D step reached, the material cause labelled as a candidate, and the flag. The effectiveness-check date goes in once one is committed. The escape clock, containment and recurrence are carried forward unchanged, because `ncr-writeup` owns them. Had no row existed, Claude would have created it from the NCR it was handed.